Code that Claude Science runs in its default virtual machine on a Mac or Windows PC is kept away from files you haven't added. To let it read, save, and overwrite files in one of your folders, use the **+** button in the message box and choose **Add folder**. Permanent deletion of files becomes possible as well after you allow deleting in that folder. The Claude desktop app must be at version 19.9903.1 or later for saving to work.